Twenty models are supported by Linked billing, the Claude API beta for customer-paid usage:

- Fable: `claude-fable-5-2`, `claude-fable-5-1`, `claude-fable-5`
- Mythos: `claude-mythos-5-2`, `claude-mythos-5-1`, `claude-mythos-5`, `claude-mythos-preview`
- Opus: `claude-opus-5-6`, `claude-opus-5-5`, `claude-opus-5`, `claude-opus-4-8`, `claude-opus-4-7`, `claude-opus-4-6`, `claude-opus-4-5-20251101`
- Sonnet: `claude-sonnet-5-6`, `claude-sonnet-5-5`, `claude-sonnet-5`, `claude-sonnet-4-6`
- Haiku: `claude-haiku-5-5`, `claude-haiku-4-5-20251001`

A request to one of these models needs the beta header `user-profiles-billing-2026-10-01` only when its body sends `billing_policy`, the field that selects who pays.